Model support for the text editor tool is complete: every Claude model can use it. The tool gives Claude commands for viewing, creating and editing text files, and developers reach it through the Messages API, where its status is Available for all models. A request supplies it in the `tools` array under the name `str_replace_based_edit_tool`. When it is combined with other Claude tools, the tool version should be matched to the model being called.